`web_search`, the search tool in Claude Managed Agents, came under organization control in two steps, as reported on October 20, 2026. Sessions had followed the **Allow web search** setting on the Claude Console's **Capabilities** page since October 6, and that page's web search domain restrictions since October 14. The agent received a result only if the organization's restrictions and the tool's own `allowed_domains` or `blocked_domains` list both allowed it.